SEP-2575, created on 2025-06-18, sets out three design principles for the Model Context Protocol (MCP) and ranks them by preference. First comes prioritizing statelessness. Second is preferring state references, that is, references to state passed in every request. Third and last is treating statefulness as a last resort. Together they guide the proposal's "pay as you go" model, in which protocol complexity is taken on only where it is needed.